The term Safety Notice refers to a message from Anthropic, read through the Safety Cases API, which is in beta as part of the Compliance API. A notice concerns one or more of your Safety Cases (cases that list flagged messages for your team to investigate), which it names in `case_ids`, or it concerns your organization as a whole. Its `kind.type` is `response_requested`, `warning` or `question`. Anthropic can add other kinds, so a client should accept a value that it doesn't recognize.